Kelly Uhlrich, COO at the customer experience provider Humach, emphasized the importance of a unified solution for customer experience management that does not rely on multiple vendors. Her point appears in the Claude case study on Humach under versatility, one of the reasons the company chose Claude in Amazon Bedrock. The case study calls Claude's ability to handle multiple use cases within a single model family a significant advantage.